A growth marketer at a language-learning startup has two ideas to test: a new headline on the signup page, and a redesigned pricing page hosted at a different address. Before launching either one, he also wants to work out how large a sample he needs.

The Wingify plugin for Claude, which lets teams manage testing campaigns directly from Claude, includes tools for this setup stage. For the headline, the matching tool is `create_ab_campaign`, which creates an A/B campaign. For the redesigned page at its own address, there is `create_split_url_campaign`, for split URL campaigns. His sample size question maps to `calculate_sample_size_tool`. If he later wants a copy of a campaign he already has, Wingify offers `clone_wingify_campaign_tool`. All four tools come with the Wingify plugin in the Claude marketplace.